Partway through a Claude Managed Agents session, you may find that it needs a different tool list or another MCP (Model Context Protocol) server, while the stored agent should stay untouched. Wait for the `idle` status, then override the configuration for that one session. Credentials need planning ahead, because the attached vaults (`vault_ids`) can be set only when the session is created. The call that swaps `agent.tools` and `agent.mcp_servers` this way is `sessions.update()`.